**Replacing a "please don't open links" instruction**

The prompt for a game studio's code-review agent contains a line asking it never to open URLs found in code comments. The lead developer would rather remove the ability than ask nicely.

Claude Managed Agents (beta) lets a built-in tool be disabled outright. Set `enabled` to false in that tool's entry in the `configs` array of the toolset. The tool that fetches content from a URL is `web_fetch`, so the Python SDK call is:

```python
agent = client.beta.agents.create(
    name="Coding Assistant",
    model="claude-opus-5-6",
    tools=[
        {
            "type": "agent_toolset_20260401",
            "configs": [
                {"name": "web_fetch", "enabled": False},
            ],
        },
    ],
)
```

The remaining tools stay on, because the toolset enables everything by default. That includes `web_search`, which needs its own entry with `enabled` false to be turned off as well.